**Base URL on cloud provider connections (Claude Code 2.1.336)**

Base URL support for provider connections arrived in Claude Code 2.1.336 on December 3, 2026. It applied to four connection types: Amazon Bedrock, Mantle, Google Cloud's Agent Platform and Microsoft Foundry. The support was for organizations managed in Anthropic's Enterprise Admin Console. For those same organizations, the release also changed Amazon Bedrock connections in AWS GovCloud that have no base URL so that they use the FIPS endpoints.